# Side by side: two ways to handle an editable file already sent to Claude

A conversation is under way, and its opening message or `system` field contains a file that other people can edit. Claude's earlier `thinking` blocks are valid only while the content before them is unchanged, so there are two routes.

| | Leave and append | Move and strip |
|---|---|---|
| Opening message and `system` | Kept as last sent | File text removed |
| New versions | Appended `tool_use` / `tool_result` pairs | Also delivered in `tool_result` blocks |
| Thinking | Kept, back to the last change of those parts | All earlier `thinking` and `redacted_thinking` deleted |
| Drawback | Old text still reads as an instruction | Earlier reasoning is lost |
| Extra step | If those parts changed earlier, send `"drop_block"` (needs `adaptive` thinking) | Strip once, between tool rounds, and record it |
| Missing file tool | Append with `defer_loading: true`, announce with a `tool_addition` block | Add a regular tool in the same request |

Three facts can settle the choice.

First, moving without stripping fails: on 2026-12-16 the Claude API returned a 400 for that edit with `prefix_mismatch_behavior` set to `"error"`.

Second, the deferred-tool route uses the beta `mid-conversation-tool-changes-2026-07-01` and needs a non-deferred tool already in `tools`. Lacking one, take the right-hand column.

Third, the left-hand column cannot be used to retain a secret, injected text or personal data that must be deleted. A secret or such data comes out of `system`, `tools` and every message and summary holding it. The thinking after its first appearance is then deleted, all of it if the text sat in `system` or `tools`. That removal is intentional and stays.